A personal finance columnist wants to know how often a money assistant invents things, since a made-up figure could mislead a reader. Rocket Money reported near-zero hallucinations, meaning cases of a model making something up, across the beta of Rowan, its financial agent built on Claude. The claim is the company's own and covers the beta period. Chase Adams, VP of AI Engineering, said: "We haven't had any meaningful hallucination patterns with our beta users so far, and when someone thinks they've found one, it usually turns out to be a data problem under the hood, not the model making something up." His word was "usually," and the apparent errors traced to the underlying data.